`slack_grid_channel` is a source level, meaning a settings level that a value can come from, under `items.sources.model` and `items.sources.reply_mode` in the Anthropic Terraform provider's `anthropic_beta_claude_tag_slack_workspaces` data source. It contains a nested `slack` object with Slack's own identifiers for the channel under that other workspace. Inside it, `channel_id` starts with `C` or `G`, such as `C0456EFGH`. The second attribute, `workspace_id`, identifies the workspace the channel is in and starts with `T`, such as `T0123ABCD`. Both are read-only strings.